A report that groups Claude Managed Agents tool calls by permission policy needs a fallback for events recorded before policy details were attached. The outcome field `evaluated_permission` supplies it. Count an old event with `"ask"` under `always_ask`, and count one with `"allow"` under `always_allow`. The rule applies to events that predate the `evaluation` field, the object whose `type` names the policy on most tool-use events.